**"Training slow" in spatial transcriptomics models**

"Training slow" is an issue in the troubleshooting table of the spatial deconvolution reference, a document in the scvi-tools skill of Anthropic's bio-research plugin. The cause it gives is a large spatial dataset, and the solution is to reduce `max_epochs` and increase `batch_size`. In the document's DestVI pipeline, which estimates cell type proportions per spot, the number of training epochs for the spatial model is passed like this:

```python
spatial_model.train(max_epochs=max_epochs_spatial)
```

The pipeline function `deconvolve_spatial` sets `max_epochs_spatial=500` by default.